**Decision guide: delete, hide, or restrict a Claude Code skill**

Claude uses skills when they are relevant, and you can also run one by typing `/skill-name`. Before deleting a skill that gets in the way, decide which outcome you want.

**You still want your own skill, but only when you call it.** For a personal or project skill, add one frontmatter field so that Claude stops invoking it unprompted:

```yaml
---
name: deploy
description: Deploy the application to production
disable-model-invocation: true
---
```

**You want that result without touching the file.** Give the skill the value `"user-invocable-only"` in the `skillOverrides` setting.

**One bundled skill is unwanted.** Bundled skills are those included with Claude Code, such as `/batch`. Setting one to `"off"` in `skillOverrides` hides that skill alone. This example combines both override values:

```json
{
  "skillOverrides": {
    "deploy": "user-invocable-only",
    "batch": "off"
  }
}
```

**You want bundled skills off as a group.** Set `disableBundledSkills` to `true`. The `/doctor` setup checkup remains typable unless you set `DISABLE_DOCTOR_COMMAND` or add `"doctor": "off"` to `skillOverrides`.

**Your own skill is obsolete.** Remove its folder, either `.claude/skills/<skill-name>/` in the project or `~/.claude/skills/<skill-name>/` for a personal skill. `/skills` stops listing it in the same session, and whatever was already loaded from it follows the skill content lifecycle.

**The skill arrived with a plugin.** Disable or uninstall that plugin through the `/plugin` menu, or use `/plugin uninstall <plugin-name>@<marketplace-name>`. Claude Code unloads the plugin's skills once the change applies, or at the next restart.